A small team has built a help desk assistant on the Claude API and now wants it to find past tickets that mean the same thing as a new one. An engineer spends an afternoon looking for an Anthropic model that turns ticket text into vectors and finds none.

There is none to find: Anthropic does not offer its own embedding model. Embeddings, the numerical representations of text that measure semantic similarity, come from a separate provider. Anthropic's embeddings guide covers Voyage AI by MongoDB, one provider with a wide variety of models and capabilities, including general-purpose, multimodal, contextualized, and domain-specific embedding models.

Anthropic also advises assessing a variety of embeddings vendors to find the best fit for the specific use case, so the team should compare Voyage AI with others. To try Voyage AI, the engineer creates a model API key in MongoDB Atlas and sets it as the `VOYAGE_API_KEY` environment variable.